# Decision guide: turning off worktree hooks for Claude Desktop SSH hosts

From Claude Desktop 18.57950.1, an SSH remote session started with **Worktree** on a Linux host runs that host's `WorktreeCreate` hook by default. The hook runs outside the sandbox as the SSH user, so check your hosts' hooks before devices update, and then decide whether it should run.

**Does your setup run the hook at all?** Claude Desktop skips `WorktreeCreate` in cases such as these:

- The hook is defined in the project's `.claude/settings.json`.
- The Enterprise Admin Console supplies the device's configuration.
- The Claude API is the inference provider.
- A Claude apps gateway supplies `code` settings to Code sessions.

The list gives examples and isn't complete.

**Should the hook be off on all hosts?** Add `EnterWorktree` to `disabledBuiltinTools` in Claude Desktop's configuration.

**Should it be off on one host only?** Set `disableAllHooks` in that host's Claude Code managed settings:

```json
{
  "disableAllHooks": true
}
```

This choice has side effects. On the host, the key also stops the hooks of copied plugins, hooks that users set up there, and the hooks in the host's managed settings. Deploying new managed settings can also replace Claude Desktop's policy, sandbox included, so follow the procedure "Add a key to Claude Code managed settings".

**What happens to cleanup?** Both settings switch off the `WorktreeRemove` hook as well. That hook otherwise runs on the host, in Claude Desktop 19.28495.1 or later, when a user deletes a session that works in a folder `WorktreeCreate` created.